Speaking a message instead of typing it became possible in the side panel of Claude in Chrome on 2026-08-25. Before using it, a person opens the extension's settings and allows the microphone, which is a one-time step. The feature is called dictation, and it was announced under Cowork in the release notes for Claude Desktop v1.37937.0.